**Q: We send lists of content blocks with `addUserMessageOfBlockParams` all over our Java code. What are these methods called in v3 of the Claude SDK, and is it only `MessageCreateParams`?**

Four builders are affected in Java SDK v3 (API version `2026-10-21`): those of `MessageCreateParams`, `StructuredMessageCreateParams`, `MessageCountTokensParams`, and `BatchCreateParams.Request.Params`. The v2 standard and beta names each map to one v3 name:

| v2 | v2 beta | v3 |
| --- | --- | --- |
| `addUserMessageOfBlockParams` | `addUserMessageOfBetaContentBlockParams` | `addUserMessageOfContentBlockParams` |
| `addAssistantMessageOfBlockParams` | `addAssistantMessageOfBetaContentBlockParams` | `addAssistantMessageOfContentBlockParams` |
| `addSystemMessageOfBlockParams` | `addSystemMessageOfBetaContentBlockParams` | `addSystemMessageOfBlocks` |

The system method breaks the pattern of the other two: its v3 name ends in `OfBlocks`, so a blanket search and replace would get it wrong.